**How to request an API integration with the CrowdStrike Falcon Foundry plugin**

The CrowdStrike Falcon Foundry plugin for Claude builds Falcon Foundry apps from a plain-language description. These steps follow the behavior that its marketplace listing describes.

**1. Describe the app.** Name the API, the endpoint and what should use it. The listing's own example asks for an app with an Okta API integration, says "Share its listUsers endpoint with Falcon Fusion SOAR", and then requests a workflow to list users on demand and a UI extension that displays the results.

**2. Check the version of the API spec.** Claude imports OpenAPI specs for API integrations. A Swagger 2.0 spec is converted to OpenAPI 3.0 automatically by means of:

```
npx swagger2openapi
```

Two conditions apply to that conversion. Node.js is required, and the step makes a network call to the npm registry.

**3. Let the Foundry CLI create the structure.** Claude scaffolds the whole app with the Foundry CLI, and it also models collection schemas. Manually creating directories that bypass the manifest is one of the common failures that the listing identifies.

**4. Expect commands to be validated.** The plugin's CLI guard hook checks commands to prevent such failures, which also include a missing `--no-prompt` flag. The listing presents this as part of how the plugin enforces platform-specific patterns that are hard to pick up from documentation alone.